Help-desk tickets at a consumer-electronics company often read "Claude answers me oddly." The cause is usually something the employee saved in their settings, so the tools developer has been asking for screenshots.

The Compliance API can return that text. From October 15, 2026, in beta for Claude Enterprise organizations, it provided what each member saved as **Instructions for Claude** in claude.ai and as **Global instructions** in Cowork:

```
GET /v1/compliance/organizations/{org_uuid}/user_preferences
```

The call uses the existing Compliance Access Key with the `read:compliance_user_data` scope.

An empty result is not conclusive. On January 5, 2027, the endpoint began withholding instructions for some members who were part of a domain claim or started moving their personal account's data into an organization. Those members appear to have no instructions, even if they save new ones later.